To prevent the confused deputy problem when Zoom Video SDK writes recordings to your Amazon S3 bucket through an IAM role, set the External ID to your Zoom account ID. In the role's trust relationship, the line under `StringEquals` reads:

```json
"sts:ExternalId": "YOUR_ZOOM_ACCOUNT_ID"
```

This role-based setup is called Cross Account Access. The partner-built Zoom plugin's guide to Bring Your Own Storage (BYOS), in Anthropic's knowledge-work-plugins repository, lists the External ID setting among its security best practices and prefers Cross Account Access to AWS access keys when possible.